# Personalized tutoring as a supply problem: the case of Solvely

Richard Zhang, co-founder of the education company Solvely.ai, describes the difficulty facing education as a supply challenge. Schools spend half their budgets on teaching staff, he argues, and still most students cannot get personalized education. Those juggling family, work, and studies have the hardest time. Zhang saw large language model (LLM) technology as the first real chance to deliver personalized education at scale, and Solvely was founded to tackle this shortage.

One answer Solvely built is "Study Mode," part of its homework support. The feature leads a student through every step of a solution the way a tutor would, with the aim of building genuine understanding rather than simply checking answers. Around it sit other Claude-powered tools: study guides, flashcards, and quizzes turned into games with immediate feedback; help with research, paper formatting, and citations; and exam preparation adjusted to each student's learning style and knowledge gaps.

Anthropic's case study on Solvely illustrates the step-by-step approach with two student accounts. A physics student scored 62% on a first midterm and later reached a B average, saying, "Instead of copying answers, I'm learning to solve problems on my own." An AP Calculus student rose from C to B+ within two months and gave this reason: "The breakdown of each step and explanation of WHY we do each part made everything click." Each account comes from a single student.